With no runtime configuration at all, a hillclimb `report.html` surfaces six fields: `latency_s`, `tool_calls`, `web_searches`, `out_tokens`, `in_tokens` and `cost_usd`. Those defaults apply when `perf_fields` is missing from the hillclimb/v2 state. Choosing your own set means supplying that array, whose elements are `PerfField` objects with a string `id` and, optionally, a `label` and a `unit`.

```json
{ "perf_fields": [{ "id": "latency_s", "label": "Latency", "unit": "s" }] }
```